`add_watchlist_instruments`, `create_watchlist` and `delete_watchlist` are watchlist tools included in the Webull plugin for Claude. The plugin, listed in the Claude marketplace on claude.com, connects a user's Webull account to Claude, and its listing names watchlist management among the things a user can do without leaving the chat. All three appear under the listing's "Tools" heading.

```
add_watchlist_instruments
create_watchlist
delete_watchlist
```